Planning at Tomás's food distribution business stalls at the same point each cycle. Nobody can start on scenarios until someone has hand-keyed the closed period's results into the forecast, and now and then one case gets built on older numbers than the others.

When he hands the forecast to Claude, the opening words of his prompt remove that bottleneck:

```
Pull the latest actuals into the driver model
```

Actuals are the real results of a closed period, and the driver model is the forecast model built on business drivers. This instruction makes Claude rebase the forecast on the period that just closed. Every scenario then starts from the same true-up, meaning the same alignment of the forecast with real results. The planning cycle also stops waiting on a manual roll-forward. Tomás follows it with the rest of the request: extend four quarters, then run base, upside and downside scenarios.